The endpoint `/v1/files` is the one named as applicable for the Files API's data handling status on Claude Platform. Two statuses attach to it: not eligible for zero data retention (ZDR), and not eligible for HIPAA. The Files API stores uploaded files and identifies each by a `file_id`. On the ZDR side, the accompanying detail is that files are retained until they are explicitly deleted or reach their configured expiration.